A sector analyst covers subscription software one week and asset-heavy manufacturers the next, and the same basic columns do not suit both groups. The comps-analysis skill in Anthropic's anthropics/financial-services repository lists optional operating metrics for Claude to choose from, by industry or purpose, when building a comparable company analysis:

- Both quarterly and LTM (last twelve months) figures, if seasonality matters
- Free Cash Flow (FCF), for capital-intensive or SaaS businesses
- FCF Margin, which is FCF divided by revenue, for cash generation efficiency
- Net Income, for mature, profitable companies
- Operating Income, for businesses with varying D&A (depreciation and amortization)
- CapEx metrics, for asset-heavy industries
- Rule of 40, growth % plus margin %, specifically for SaaS
- FCF Conversion, for advanced quality of earnings analysis

Her software peers are candidates for Free Cash Flow and Rule of 40, while the manufacturers are candidates for CapEx metrics.